Amara's hiking-route viewer looks right on her laptop, but in the Claude app on her iPhone the map area misbehaves. She has been taking screenshots and squinting at them, because she assumed a phone app gives her no console to read.

The viewer is an MCP App, an interface shown for an MCP tool call. The Claude iOS app renders an MCP App inside a `WKWebView`, and that web view can be inspected from a connected Mac with Safari's Web Inspector. Apple's guide to inspecting iOS, at https://developer.apple.com/documentation/safari-developer-tools/inspecting-ios, covers the setup.

Once the iPhone is connected, the Claude web view appears under the device in Safari's **Develop** menu. From there Amara can use the console, the network panel and the element inspector as she would on desktop.